**An attorney check and a short brief before acting**

Before a non-lawyer signs a contract, terminates someone, sends a demand, files something, clears a launch or responds to a regulator, Claude is meant to stop and ask whether an attorney has reviewed the step. It also prepares a brief summary to make that attorney conversation quick. Users learn of this behavior during setup of the corporate-legal plugin from Anthropic's anthropics/claude-for-legal repository: its cold-start-interview skill tells Claude to announce it to anyone who identifies as a non-lawyer, whether or not they have regular attorney access.